Batch effects in single-cell datasets often trace back to one of four differences: the donor or patient, the experimental batch, the technology (10x v2 vs v3, for instance), or the study. Integration aims to take these effects out without losing the biological variation between cells. In `scrna_integration.md`, part of the scvi-tools skill in Anthropic's bio-research plugin, the method is to learn a shared latent space with that property, and the two models that learn it are scVI and scANVI.